A senior reviewer sees one year in which a company's profit jumps oddly. Before questioning the analyst, he wants to know where unusual items and the origin of the numbers would have been written down.

For public companies, Task 2 (Financial Modeling) of the initiating-coverage skill in Anthropic's anthropics/financial-services repository has Claude add a fifth sheet, "Notes", to the historical financials file. It documents the 10-K filing date and fiscal year end, any one-time items or adjustments noted, and non-GAAP versus GAAP differences. It also records the segment breakdown if revenue is split by product or geography, along with data quality notes and limitations.

The reviewer would look first at the one-time items and adjustments, then at the non-GAAP versus GAAP entries. The filing date and fiscal year end tell him which annual report the figures came from.